**Building a compatibility matrix for the Files API. Should the rows be models?**

*I started listing `claude-haiku-4-5-20251001`, `claude-sonnet-5-6` and so on, expecting gaps for the smaller ones.*

Model rows would all look identical, because the Files API is available on every model. Support varies by platform and API, so use those as your axes:

| Platform | Messages API | Managed Agents |
| --- | --- | --- |
| Claude API | Available | Available |
| Claude Platform on AWS | Available | Available |
| Claude Models on Google Cloud (Anthropic managed) | Available | Available |
| Microsoft Foundry (hosted on Anthropic) | Available | Not listed |

Every Available cell covers all models. File type is a separate question: a `file_id` in a Messages request works on models that support that type.